**Is the built-in MCP logging feature going away? I saw a deprecation notice and I'm worried my server will break.**

The Logging feature of the Model Context Protocol (MCP) is deprecated as of protocol version `2026-07-28`, a change made through SEP-2577. Deprecated does not mean removed, though. MCP's feature lifecycle policy keeps the feature in the specification for at least twelve months after the release of that revision, and only after that period does it become eligible for removal. Your server's logging is therefore still part of the specification for now. Use the time to plan a move, because existing implementations SHOULD migrate to `stderr` logging for stdio transports, or to OpenTelemetry for structured observability.